**Server-side or client-side? Picking a refusal fallback mechanism in the Claude Java SDK**

A refusal is a response whose `stopReason()` equals `Optional.of(StopReason.REFUSAL)`. Such a response includes `stopDetails()`, an Optional holding an optional `category()` and an optional `explanation()`. Those details describe the refusal, but nothing continues the request unless fallbacks were turned on: they are opt-in on the Claude API, and a refused request without them stops.

For new `claude-fable-5-2` code, including the server-side `fallbacks` parameter is the recommended default. The table sorts out which form fits.

| Situation | Mechanism |
|---|---|
| Server-side support exists and the default fallbacks suit you | `.fallbacksDefault()` on the beta builder |
| Server-side support exists and you want to name the models | `.fallbacksOfFallbackParams(...)` on the beta builder |
| The provider has no server-side fallback support | client-side `BetaRefusalFallbackInterceptor` |

Both server-side rows are beta. They depend on the header `server-side-fallback-2026-07-01`, which Java code adds through an `AnthropicBeta` constant, and they go through `client.beta().messages()`. Naming Claude Opus 4.8 explicitly looks like this:

```java
import com.anthropic.models.beta.AnthropicBeta;
import com.anthropic.models.beta.messages.MessageCreateParams;
import com.anthropic.models.messages.Model;

MessageCreateParams params = MessageCreateParams.builder()
    .model("claude-fable-5-2")
    .maxTokens(16000L)
    .fallbacksOfFallbackParams(List.of(
        BetaFallbackParam.builder().model(Model.CLAUDE_OPUS_4_8).build()))
    .addBeta(AnthropicBeta.SERVER_SIDE_FALLBACK_2026_07_01)
    .addUserMessage("Draft the release summary.")
    .build();
```

Replacing the `.fallbacksOfFallbackParams(...)` call with `.fallbacksDefault()` gives the first row, and the `.addBeta(...)` line stays. For the third row, the Java SDK repository contains a sample at `anthropic-java-example/src/main/java/com/anthropic/example/FallbacksExample.java`.